The class-reminder agent at a group of yoga studios is announcing last season's timetable. An instructor set it up, she's on a retreat without a phone, and the studios' server administrator wants to correct the message and fire off a run right away.

On self-hosted Claude Managed Agents, he can't do either. For a scheduled deployment, which starts an agent at set times, three actions belong to the creator alone: updating it, unpausing it, and running it manually.

An administrator does have three powers over anyone's scheduled deployment: reading, pausing, and archiving. He can read the deployment to confirm the problem and pause it so the wrong reminders stop. Pausing has a consequence here, since only the instructor can unpause it when she gets back and makes the edit.